Imagine an allowed Model Context Protocol (MCP) hostname whose only address is `10.1.2.3`. Self-hosted Claude Managed Agents accepts the agent when you save it, yet the MCP tools never appear, since allowed hostnames are reached only at public addresses by default. The same happens for names that resolve only into `172.16.0.0/12` or `192.168.0.0/16`, as well as the rest of `10.0.0.0/8`. Provided that you control the name's DNS records, keep it in `mcp.allowed_hostnames`, repeat it with no port in `mcp.private_hostnames`, and apply that change.